Before handing a new setup to the developers, an administrator named Anselm wants a single terminal command that saves one test note for an agent through the company's Google Cloud access to Claude.

The Claude API's Create a Memory endpoint does this: it adds a memory, a text document at a path, to a memory store. With the project, workspace ID and memory store ID (`memstore_...`) set as environment variables, the curl call on Google Cloud (Anthropic managed) is:

```bash
curl https://claude.googleapis.com/v1/projects/$ANTHROPIC_GOOGLE_CLOUD_PROJECT/locations/global/workspaces/$ANTHROPIC_GOOGLE_CLOUD_WORKSPACE_ID/invoke/v1/memory_stores/$MEMORY_STORE_ID/memories \
    -H 'Content-Type: application/json' \
    -H 'anthropic-version: 2026-10-21' \
    -H 'anthropic-beta: agent-memory-2026-07-22' \
    -H "Authorization: Bearer $(gcloud auth application-default print-access-token)" \
    -d '{
          "content": "content",
          "path": "/P"
        }'
```

The endpoint returns a memory object with an `id` of the form `mem_...`. Create operations default to `view=basic`, so Anselm should expect `content` to be `null`, while `content_size_bytes` and `content_sha256` are set.